**Long, narrow images and what stops them in Claude**

A tall 600×3000 phone screenshot, scaled down for a standard-tier Claude model, ends up 1,568 px high while using well under the 1,568 visual tokens available, because its narrow width needs few 28×28 patches. The token budget is not the constraint here; side length is. Standard-tier models allow no side beyond 1,568 px, and high-resolution-tier models allow none beyond 2,576 px. This cap is called the edge limit, and elongated shapes such as this one, or a wide panorama, are the only ones whose final size it decides.